The repository selector sits below the input box at claude.ai/code and in the Code tab of the Claude mobile app, and it chooses the repository Claude works in during a Claude Code cloud session. If the input box at claude.ai/code is in the middle of the window, open the folder menu, which is the first control under the box, and then its **Repositories** submenu. You can add several repositories so that one session works across all of them.